The brand-style skill in Anthropic's Small Business plugin offers two paths for capturing an owner's brand. In the first, the owner pastes a website link, and Claude fetches the site with the WebFetch tool to pull the logo URL, the primary brand colors and the tagline. The colors come from the CSS, the theme or the social-preview image. In the second, the owner describes the look in plain words, such as "navy and warm gray," and Claude translates the words into real colors itself.